`context_window.total_input_tokens`, in the JSON that Claude Code sends to a status line script, adds three counts together: `input_tokens`, `cache_creation_input_tokens`, and `cache_read_input_tokens`. For example, 8500 input tokens, 5000 tokens written to cache, and 2000 tokens read from cache give a total of 15500. Its companion, `context_window.total_output_tokens`, holds the output tokens from the most recent response.